A newsletter team runs a research agent on Claude Managed Agents. In mid-October 2026 the agent stopped citing a trade news site, although nobody had edited it and the site is still in `allowed_domains` on its `web_search` tool.

The place to look is the **Capabilities** page of the Claude Console. Managed Agents sessions follow the organization's web search settings there: the **Allow web search** setting since October 6, 2026, and the web search domain restrictions since October 14, 2026.

The agent receives only the search results that both layers allow: the organization's domain restrictions, and the `allowed_domains` or `blocked_domains` list on the agent's `web_search` tool. If the organization's restrictions exclude the trade site, its results never reach the agent. The fix is then a change on the Capabilities page, since the agent's own list already permits the site.